**When an agent and a review tool write to the same memory**

A review tool may read a memory, prepare a correction, and submit it after an agent session has already changed that memory. An unguarded update could then replace the agent's newer text. Claude Managed Agents memory stores (beta, shared across sessions) prevent this by letting an update go through only while the stored content hash matches the hash the tool originally read. If the hashes differ, the tool fetches the memory again and retries with the current state as its starting point. The guard is the `content_sha256` precondition, passed on `POST /v1/memory_stores/{memory_store_id}/memories/{memory_id}`.